# How to make a service account a workspace admin through the Claude API

These steps use curl and the Claude API's Update Service Account Workspace Member endpoint.

**1. Get the right credential.** The endpoint requires an OAuth access token carrying the `org:admin` scope. One way to obtain it is this command:

```bash
ant auth login --scope org:admin
```

A workload identity federation (WIF) rule is the other way. An Admin API key will not work, since this endpoint does not accept one.

**2. Send the request.** The token travels in the `Authorization` header as a Bearer credential. Although the variable below is named `ANTHROPIC_API_KEY`, it must hold the OAuth access token from step 1.

```bash
curl https://api.anthropic.com/v1/organizations/workspaces/$WORKSPACE_ID/service_accounts/$SERVICE_ACCOUNT_ID \
    -H 'Content-Type: application/json' \
    -H 'anthropic-version: 2026-10-21' \
    -H "Authorization: Bearer $ANTHROPIC_API_KEY" \
    -d '{
          "workspace_role": "workspace_admin"
        }'
```

The `anthropic-version` header is an optional string on this endpoint. Here it is set to `2026-10-21`.

**3. Read the response.** Success comes back as HTTP 200 with a `ServiceAccountWorkspaceMember` object. This sample uses placeholder IDs:

```json
{
  "created_by_actor_id": "created_by_actor_id",
  "implicit": true,
  "service_account_id": "service_account_id",
  "type": "service_account_workspace_member",
  "workspace_id": "workspace_id",
  "workspace_role": "workspace_admin"
}
```

Of the six fields shown, `implicit` is a boolean and `type` reads `"service_account_workspace_member"`. Check `workspace_role` to see the role in the returned membership, and check `workspace_id` and `service_account_id` against the IDs you placed in the URL.